"Definitely Related" is the strongest category in the five-category example scale of the NIH/FDA protocol template in Anthropic's clinical-trial-protocol skill (anthropics/healthcare repository). It applies when there is clear evidence of a causal relationship and other possible contributing factors can be ruled out. The event, which may be an abnormal laboratory result, occurs in a plausible time relationship to administration and cannot be explained by concurrent disease or other drugs or chemicals. The response to withdrawing the intervention (dechallenge) should be clinically plausible, and the event must be pharmacologically or phenomenologically definitive, with a satisfactory rechallenge procedure if necessary.